A seller preparing to talk to a prospect can type a request such as the following into Anthropic's knowledge-work-plugins sales plugin:

```
Research Acme Corp before my call tomorrow
```

Back comes an overview of the company, its recent news, its likely priorities and how well it fits the seller's ideal customer profile (ICP), plus a check on whether the CRM already holds that company. The skill behind this is `account-research`.